An optimized Agent Skill description can overfit, meaning it works for the specific phrasings it was tuned against and fails on new ones. To learn honestly whether the `description` in `SKILL.md` generalizes, the author needs prompts that played no role in shaping or choosing it. Newly written queries meet that condition, since the optimization loop never saw them. This is the reason a final test uses 5-10 fresh queries, some that should trigger the skill and some that should not.